**We tuned all our prompts for Claude Opus 5.5 and don't want to redo that work. Responses are slower and costlier than we'd like, though. Any knob short of switching models?**

Lower the effort level. Effort is a Claude Platform setting, chosen for each request, that trades intelligence for latency and cost inside a single model, so you stay on Claude Opus 5.5. The saving has a price in quality. In Anthropic's October 2026 internal benchmark of 134 repository coding tasks, Claude Opus 5.5 passed 72.1% of attempts at $4.78 per attempt at `medium`, its default, and 63.0% at $1.84 per attempt at `low`. Anthropic suggests lower effort when costs are too high and quality is already fine. See platform.claude.com/docs/en/build-with-claude/effort.